The Claude marketplace listing for TopCounsel by The L Suite names two web addresses for further reading. After describing the plugin's outside counsel recommendations and the ranking algorithm behind them, it says: "Learn more at topcounsel.ai and lsuite.co." The first address ends in .ai, and the second ends in .co.